A technical writer approves Claude Code's documentation changes from two places: a chat app with plenty of space and a smartwatch alert with a single line. She wants to see which file Claude is writing whenever space allows.

Her bridge is a Claude Code channel, an MCP server that can relay permission prompts. The field she needs in each permission request is `input_preview`, which holds the tool's arguments as JSON-shaped display text, keyed per top-level field. For `Bash` it is the command; for `Write` it is the file path and the content. Her server decides what to show, so it can render `input_preview` in the chat message and omit it from the one-line alert. The field is untrusted unless she controls the client fleet.

Channels are in research preview; Team and Enterprise organizations must enable them.